**I've got a pretty big file to upload to Claude from a Ruby script, and I'd rather not slurp the whole thing into memory first. What can I pass as `file:`?**

Pass a `Pathname`. In the Anthropic Ruby SDK, that sends the file name and avoids paging a large file into memory:

```ruby
require "pathname"
anthropic = Anthropic::Client.new

file_metadata = anthropic.files.upload(file: Pathname("/path/to/file"))
puts(file_metadata.id)
```

File upload parameters take other forms as well, including raw contents and a `StringIO`. For raw contents, the call is `anthropic.files.upload(file: File.read("/path/to/file"))`. The upload returns file metadata, and its `id` field identifies the uploaded file.